A voice-over script generator has hundreds of paying creators, and its only per-creator marker on Claude API calls is a username copied into `metadata.user_id`. The owner assumes that one creator's abusive prompts would be treated as that creator's problem.

That assumption is unsafe. Anthropic runs automated safety classifiers over API traffic. On a platform with no user profiles, every request arrives under the one organization, and the free-text `metadata.user_id` is the most that tells end customers apart. A single creator can therefore trigger an enforcement action, such as a restriction or a ban, that applies to the whole organization.

A user profile is Claude Platform's way of attributing requests to one end customer. The owner creates one per creator through `POST /v1/user_profiles` and sends the returned `uprof_` ID with that creator's requests. An enforcement action can then apply to the one profile instead of the organization.